**We validate incoming JSON strictly. For the Inference hooks prompt frame, can I declare `metadata` as a required, empty object?**

That schema is too tight in both directions. `metadata` is a reserved extension map of string keys to string values. Anthropic sends it empty today:

```json
{ "metadata": {} }
```

Your AI security server should nonetheless require nothing from it. Marking the field as required fails if it is absent, and insisting on emptiness fails if keys appear. The server has to tolerate all three situations: the field missing, the field present, and the field containing keys you haven't seen. Declare it optional with arbitrary string entries, and don't make a verdict depend on any key being there. Inference hooks are available only to Claude Enterprise organizations.